An open-air cinema's chat assistant checks the evening's forecast, and its developer has sketched a loop: stop when a lookup is requested, then send a second request to get the answer. He also reserved exactly four display slots per reply.

Anthropic's web search streaming example for the Claude Messages API, on `claude-opus-5-6`, fits neither assumption. Everything happens within a single request. Content blocks are numbered by `index`: 0 is Claude's opening text, 1 is the search call, 2 holds the results, and the answer text starts at 3. The stream continues well beyond four blocks, and its ending is (with `usage` omitted):

```sse
data: {"type":"content_block_stop","index":17}

data: {"type":"message_delta","delta":{"stop_reason":"end_turn","stop_sequence":null}}

data: {"type":"message_stop"}
```

The last block to close has index 17, and the `stop_reason` is `"end_turn"`. The assistant should keep reading until `message_stop` and size its display dynamically.